**Q: I'm going through what Claude can do with Files.com and I care mostly about bundles. Is it only creating them, or are recipients and notifications covered too?**

Recipients and notifications are both covered. The Files.com MCP connector in the Claude marketplace lists seven tools with "Bundle" in the name. For the bundle itself there are `Create_Bundle`, `Find_Bundle` and `Delete_Bundle`. Bundle notifications have a matching set of three: `Create_Bundle_Notification`, `Find_Bundle_Notification` and `Delete_Bundle_Notification`. Bundle recipients appear with one listed tool, `Create_Bundle_Recipient`. Put another way, the create, find and delete verbs are listed for both bundles and their notifications, and create is listed for recipients.